# Skill Versions in the Claude Platform's Beta Skills API

The Claude platform's beta Skills API lets a skill exist in more than one version, and it groups the operations on those versions into a Skill Versions API, documented at platform.claude.com/docs/en/api/beta/skills/versions. That API has five operations: Create Skill Version, List Skill Versions, Download Skill Version Content, Get Skill Version and Delete Skill Version. Each of them lives under one base path, `/v1/skills/{skill_id}/versions`, in which `{skill_id}` is a placeholder for the skill being worked on.

Two of the five operations use that base path with nothing appended, and they are told apart only by their HTTP method. A `POST` request to the path is Create Skill Version, which adds a new version to the skill:

```
POST /v1/skills/{skill_id}/versions
```

A `GET` request to the identical path is List Skill Versions, which lists the versions that the skill has:

```
GET /v1/skills/{skill_id}/versions
```

The remaining three operations act on one particular version, so they extend the base path with a second placeholder, `{version}`. Get Skill Version is the plainest of these: `GET /v1/skills/{skill_id}/versions/{version}` retrieves that single version. Listing and getting therefore share a method but differ in scope, since the list call names only a skill while the get call names both a skill and one of its versions.